**Mixed estate: bare-metal hosts on SPIRE, some Okta service apps, one self-managed Kubernetes cluster. Which can federate to the Claude API?**

All three. Workload Identity Federation (WIF) authenticates workloads to the Claude API with short-lived tokens from your own identity provider, and its supported identity sources include these:

- **SPIRE hosts:** SPIFFE JWT-SVIDs, which are signed JWTs holding the workload's SPIFFE ID. Anthropic federates with any SPIFFE implementation that emits OIDC-compatible JWT-SVIDs. It also requires the `iss` and `iat` claims, which the JWT-SVID spec doesn't mandate. In SPIRE, `iss` is the `jwt_issuer` server setting and `iat` is set automatically.
- **Okta:** service application identities.
- **Self-managed Kubernetes:** projected service account tokens, which work without SPIRE in the cluster.

Each of these has its own WIF setup guide from Anthropic.